**Avoiding a plain-text key when rolling out Claude Desktop on Claude Platform on AWS**

For a rollout of Claude Desktop on 3P to many devices with Claude Platform on AWS as the provider, two methods are advised: AWS sign-in through IAM Identity Center, or a helper script on each device that outputs a short-term key. They avoid a specific exposure, an exported configuration file that carries the key as plain text and copies it to each device receiving the file. That exposure occurs when **Credential kind** is set to **Static API key**.